An analyst-turned-developer at a retailer wants her agent to look up competitors' prices online during one particular session. She adds web lookup to the tool settings in her create request on Amazon Bedrock and receives a 400 error.

The cause is a platform limit. For Claude Managed Agents sessions on Amazon Bedrock (beta), the `web_fetch` and `web_search` tools are not supported. In `POST /anthropic/v1/sessions`, the `tools` field of an `agent_with_overrides` object replaces the agent's tool configuration for that session, and any `configs` entry in it that names `web_fetch` or `web_search` makes the request fail with a 400 error. To get the session created, she removes those entries. Because `tools` is a full replacement with a maximum of 256 entries, the array she sends should still include every other tool she wants, or she can omit `tools` to keep the agent's own.